# Tool annotations in the Model Context Protocol

The Model Context Protocol (MCP) describes each callable tool with a `Tool` definition, which has a required `name` and a required `inputSchema`. In specification version 2026-07-28, the definition may also carry an optional `annotations` field. Its value is a `ToolAnnotations` object, a set of additional properties that describe the tool to clients.

```typescript
interface ToolAnnotations {
  title?: string;
  readOnlyHint?: boolean;
  destructiveHint?: boolean;
  idempotentHint?: boolean;
  openWorldHint?: boolean;
}
```

The interface has five properties, one string and four booleans, and none of them is required. The string, `title`, is a human-readable title. Each boolean has a default that applies when the property is left out:

| Property | Default | What the default says |
|---|---|---|
| `readOnlyHint` | `false` | The tool may modify its environment. |
| `destructiveHint` | `true` | Its updates may be destructive. |
| `idempotentHint` | `false` | It is not described as idempotent, so a repeated call may have a further effect. |
| `openWorldHint` | `true` | It may interact with external entities. |

A tool published with no annotations is therefore described as possibly modifying, possibly destructive, not idempotent and open-world. Two of the defaults, those for `destructiveHint` and `idempotentHint`, matter only while `readOnlyHint` is `false`.

Every property in `ToolAnnotations` is a hint. Nothing guarantees that the values faithfully describe what the tool does, and the caveat covers `title` as much as the four properties whose names end in `Hint`. For that reason, a client should never base tool use decisions on annotations that come from an untrusted server.